**LetsFG (Claude marketplace plugin)**

LetsFG is a travel plugin listed in the Claude marketplace under the title "LetsFG | Book the best flights or hotels". According to its listing, it compares flight and hotel options and the real cost of a trip before the user pays, and then books the flight or the hotel on the user's behalf. Its premise has two parts: the cheapest ticket is not always the cheapest trip, and the same hotel room is not the same price everywhere.